"Other error" appears forty times in the weekly report of a fitness-coaching app, with nothing to tell the entries apart. The app's Go backend asks the Claude API for workout plans and handles 404 and 429 explicitly, but everything else lands in a branch that logs a fixed phrase.

The `*anthropic.Error` value that the Go SDK returns for non-2xx responses carries two useful fields. `apierr.StatusCode` is the HTTP status, and `apierr.RequestID` is the ID of the failed request. Both are available in the `default` case once `errors.As` has unwrapped the error:

```go
var apierr *anthropic.Error
if errors.As(err, &apierr) {
    switch apierr.StatusCode {
    case 404:
        // bad model ID / resource
    case 429:
        // back off and retry
    default:
        log.Println(apierr.StatusCode, apierr.RequestID)
    }
}
```

The report then separates a 400 from a 500 and identifies each request. Transport-level errors fail the `errors.As` check and never reach this switch.